**The choice that shapes Claude Code billing, sign-in, and features**

Billing, authentication, inherited compliance posture, and the set of Claude Code features open to developers all depend on a single early decision in an organizational rollout. That decision is which service Claude Code uses to reach Claude, known as the API provider. The candidates are Microsoft Foundry, Google Cloud's Agent Platform, Amazon Bedrock, Claude Console, and a Claude for Teams or Enterprise subscription.